**Surely I need to lock in my model and auth strategy before learning more of the Claude API? My Java hello-world works, and those feel like the big decisions.**

The recommended order is the other way around. Right after a first Claude API call, study the Messages API patterns: multi-turn conversations, system prompts, stop reasons and other core patterns. They come first because you will use them in every Claude integration.

Once those basics are comfortable, explore four further topics on Claude Platform:

1. **Models overview**, which compares Claude models by capability and cost.
2. **Features overview**, for browsing tools, context management, structured outputs and more.
3. **Client SDKs**, the reference documentation for Python, TypeScript, C# and other client libraries.
4. **Authentication**, which compares CLI sign-in, Workload Identity Federation, App Attest and API keys.